# Architecture decision record: a watermark sync for Claude Academy enrollments

**Context.** A nightly job copies enrollments (each one member's record for one Claude Academy course) from the Admin API endpoint `GET /v1/organizations/academy/enrollments` into our warehouse.

**Decision.** The job stores the newest `updated_at` it has seen, called the watermark, and asks only for changes from that time onward:

```
GET /v1/organizations/academy/enrollments?order_by=updated_at&order=asc&limit=1000&updated_at[gte]=2026-10-08T18:04:10Z
```

The filter needs `order_by=updated_at` and a time that carries a time zone.

**Why `updated_at` suits this.** It holds the latest of three moments: when Claude Academy recorded the enrollment, when its status or badge last changed, and when the member moved it to our organization. A course moved over from a personal account counts toward us from then on, and the move sets `updated_at`, so the job picks it up.

**Consequences.**

1. *Writes are upserts on `id`.* Both `updated_at[gte]` and `updated_at[gt]` can return enrollments that last changed slightly before the requested time, so choosing `gt` doesn't remove repeats.
2. *Pages are fetched in sequence.* We raise `limit` from its default of 20 to the maximum of 1,000. Each follow-up request sends the prior `next_page` as `page`, with filters and order unchanged, until `next_page` is `null`.
3. *No parallel workers.* The endpoint has its own limit besides the Admin API's rate limit. The job sends one request at a time and, after a 429, sleeps for the seconds given in `retry-after`.
4. *The column isn't published as "last active".* Working through lessons leaves `updated_at` alone unless the status changes.
5. *Stored rows can go stale.* An enrollment is deleted when the member deletes their Claude Academy data or their Claude account, so a weekly unfiltered read replaces the table.